**`initial_events` and the starting status**

`initial_events` is a session-creation field in Claude Managed Agents (beta) whose absence determines where a new session begins. When it is omitted, the session starts in `idle`, the status in which the agent waits for input such as a user message. The spelling of the field depends on the SDK: Java and PHP use `initialEvents`, and C# and Go use `InitialEvents`.